A platform engineer is about to upgrade a plugin on an analyst's workstation. The analyst asks whether her downloaded rule tables and earlier screening results will vanish, and whether they could live on a bigger disk.

For the fraud-detection skill in Anthropic's anthropics/healthcare repository, that data is not stored with the plugin. The plugin install path is wiped on upgrade, so the skill keeps all fetched and generated state outside it, at `~/.claude/data/healthcare/fraud-detection/`, with `data-cache/` and `out/` as subdirectories. To move it, the engineer overrides the parent directory with `$CLAUDE_HEALTHCARE_DATA`. Each skill appends its own name, so the variable names the parent, not the `fraud-detection` folder. The skill resolves it once at the start of a run:

```bash
export CLAUDE_HEALTHCARE_DATA="${CLAUDE_HEALTHCARE_DATA:-$HOME/.claude/data/healthcare}"
```